**Q: Can I give one terminal its own mcpdo connections? And would that hide them from other programs I'm running?**

Yes to the first question, no to the second. Turn on private mode in MCP Inspector v2:

```sh
eval "$(mcpdo private)"
```

This creates a fresh `0700` directory under `$TMPDIR/mcp-conn-<uid>/` and exports `MCP_INSPECTOR_DAEMON_DIR` and `MCP_INSPECTOR_DAEMON_TOKEN` into the shell, which then gets its own background daemon and its own connections. Because `$TMPDIR` can be shared, the parent `mcp-conn-<uid>` directory is checked for ownership and symlinks first.

Private mode separates connections and daemon state between shells, but it is not a security boundary against your own processes. Anything running with your UID that learns the directory can read the token. For a hard boundary, use a separate user account or a container.